**Q: Do Claude Code mods only show their panes in a plain terminal? I mostly work in JetBrains and VS Code.**

Both editors are covered. A mod is a plugin whose hooks (event handlers) can change and draw in Claude Code. Its hooks run and its drawings appear when you run `claude` in any terminal, which includes an editor's integrated terminal and the JetBrains plugin. The VS Code extension's chat panel also runs the hooks and shows the drawings, subject to extension version requirements and limits.

The Code tab of the Claude Desktop app works too, outside WSL and SSH sessions, though elements marked terminal-only don't show there. In the terminal, mods need Claude Code v2.1.287 or later, and in the Desktop app they work from v2.1.286.